`results_streaming` is the method that reads the results of a Message Batch in the Claude API Ruby SDK. It lives on `client.messages.batches`, takes the batch's ID, and yields one entry at a time through `each`. Ruby has no `batches.results` method, so `results_streaming` is the call to write.

```ruby
client.messages.batches.results_streaming(batch.id).each do |entry|
  puts "[#{entry.custom_id}] #{entry.result.type}"
end
```